**Q: My repo has an unfinished plugin nested in the folder of our main plugin. If I mark the unfinished one Not available in Claude's org settings, is it hidden?**

Its files aren't. In a Claude Team or Enterprise organization, members who can see the outer plugin can read the inner plugin's files, even when the inner plugin's availability is **Not available**. Claude can also load the inner plugin's skills along with the outer plugin, for example when a `skills` path in the outer plugin's `plugin.json` covers them.

If you want a plugin hidden, don't put it inside another plugin's folder. Give it a folder of its own. Moving it doesn't clean up the past, because the outer plugin's earlier versions keep the inner plugin's files.